**Quick comparison, please: how do the two outbound network modes of the `cma-sandboxes` chart differ?**

They start from opposite ends. This Helm chart for Claude Managed Agents (beta) sandboxes on Kubernetes offers:

- **The default mode**, which lets a sandbox reach the public IPv4 internet. It blocks private address ranges, the cloud metadata server, and the addresses in `egress.clusterCIDRs`.
- **`fqdnGke`**, available only on GKE with Dataplane V2, which limits connections to port 443 on the hosts in `egress.fqdnGke.hosts`. It has no list of blocked ranges.

The missing block list matters. In `fqdnGke` mode, a sandbox can connect to whatever address a listed host's name resolves to, so put a host on the list only if you trust its DNS.